No list scan is needed when a `deployment_run.*` webhook reports on a scheduled firing in Claude Managed Agents (beta), because the event already identifies the run. Its `data.deployment_run_id` value is the ID of the deployment run, the stored record of that trigger attempt. Passing it to `client.beta.deployment_runs.retrieve(run_id)` in Python, or placing it in the path of `GET /v1/deployment_runs/{deployment_run_id}`, fetches that single record. Manual runs send no such webhook events.